An office manager named Lena, whose company uses Claude for Work, asks Claude to search the web for caterers nearby. The suggestions are in her city, although she never typed where she works, and she wonders how Claude knew.

Her IP address is the likely explanation. When members of a team or organization on Anthropic's commercial products use a feature that benefits from location data, Claude may use their IP address to determine a coarse-grained location, meaning an approximate one at the city or region level. Using web search to find local results is an example of such a feature.

This collection is optional. Lena can disable it in her own settings, and her administrator can disable it in the Team Plan or Enterprise Plan settings. Anthropic's separate country/region-level inference for security and anti-abuse cannot be toggled off.